`anthropic-java-ecosystem-test` is a module of the anthropics/anthropic-sdk-java repository that verifies the Anthropic SDK for Java still works for downstream consumers. It does three things. It runs ProGuard/R8 shrinking checks, it executes a Java consumer on a real Java 8 runtime, and it compiles and runs a Kotlin consumer with the Kotlin 1.8.20 compiler.